**Q: What are my options for picking the advisor model in Claude Code? Sometimes I want it for just one run, sometimes permanently.**

The advisor, the second model that Claude consults during a task, can be set in three ways:

- **`/advisor` command**: sets or changes the advisor mid-session and saves it as your default.
- **`advisorModel` setting**: a persistent default in your settings file.
- **`--advisor` flag**: sets the advisor for a single session at launch, as in `claude --advisor opus`.

Use the flag for a one-off run and either of the others for a lasting default. Whichever you choose, the advisor requires a main model that supports it. The feature is deprecated and turns off in January 2027.